**Privacy and data questions in a Connectors Directory submission: where each one lives**

Authors listing an MCP server in the Claude Connectors Directory meet privacy requirements in different places, depending on whether the server is local or remote.

**Local servers.** The directory has stopped accepting local servers packaged as MCP Bundles (MCPB), so a local server is distributed through the directory as part of a plugin. A local connector must include three things:

- `README.md` with a "Privacy Policy" section
- `manifest.json` with a `privacy_policies` array, when `manifest_version` is 0.2 or later
- HTTPS URLs that lead to the privacy policies

The policy itself has to address five topics: data collection practices, usage and storage, third-party sharing, data retention, and contact information. Leaving the policy out, or leaving it incomplete, results in immediate rejection.

**Remote servers, before the portal.** A privacy policy URL is among the items to prepare before opening the developer portal at claude.ai/directory/manage. The others are the documentation URL, the connector's icon and, for an MCP App (a remote server that surfaces interactive UI), carousel screenshots.

**Remote servers, inside the portal.** Data handling, the seventh step, asks about the origin and nature of the data. The author identifies the underlying API as one of three kinds: the author's own, a partner's that is proxied with permission, or a third party's that the author doesn't control. The same step asks whether the connector handles personal health data and whether it handles sponsored content.